**Avoiding JSON re-serialization mismatches with Zoom webhooks**

The request body is part of the message that is hashed to verify a Zoom webhook signature, so re-serializing parsed JSON can cause a mismatch. To avoid this, the webhook verification reference in the partner-built Zoom plugin for Claude advises preferring the raw bytes that the framework captured. Its Node.js code states the advice in a comment and keeps `JSON.stringify(req.body)` only as the fallback:

```javascript
// Prefer raw body bytes captured by your framework to avoid JSON re-serialization mismatches.
const body = req.rawBody ? req.rawBody.toString('utf8') : JSON.stringify(req.body);
```

The first choice, when available, is `req.rawBody.toString('utf8')`.